**Q: My client reconnects to a Claude Managed Agents session, pulls the event history, and finds tool calls in there. Do I just run all of them?**

Filter them first. The history you fetch after a reconnect can include calls that were already handled, so two groups must not be started:

- calls that already have a result in the history
- calls that your own record shows you started

Answer the calls that remain, for example by sending a `user.custom_tool_result` event for a custom tool call. The second check depends on your client keeping track of which calls it has started, since a call you began before the drop may have no result in the history yet.